To find which granular OAuth scope belongs to a given Zoom API endpoint, a developer using the partner-built Zoom plugin for Claude can look it up in an endpoint-to-scope table. Every scope there is built as `product:action:resource`, and some carry an extra `:admin` or `:master` ending; `cloud_recording:read:recording_settings:master` shows all four parts. The mapping cites Zoom's page at developers.zoom.us/docs/integrations/oauth-scopes-granular/. The file holding these tables is `skills/oauth/references/granular-scopes.md`, inside the Zoom plugin in Anthropic's knowledge-work-plugins repository on GitHub.